From the train, a wedding photographer checks a task on his phone and sees that Claude is still working but can't open the client folder on his studio computer. He had quit the Claude Desktop app before leaving.

This is how Claude Cowork handles local files when a session runs in the cloud, on Anthropic's servers. The session can read and write files on his computer under three conditions: the files are in folders he has connected, the desktop app is open on that computer, and the access stays within the permissions he has already set. With the app closed, the session keeps running but can't reach local files. Before leaving next time, he should confirm that the folder is connected and leave Claude Desktop open on the studio machine, so that the session can reach it while he follows along from web or mobile.